A crossword app is two weeks from releasing a hint button powered by Claude. Solvers tap a clue and receive a nudge, with no chat. The team has confirmed that hints are helpful, but nobody has tried to make the button produce something other than a hint.

That attempt belongs on the release checklist. A non-promptable offering depends on limits the product enforces on what end customers can send or see, and Anthropic's guardrail is to test the limit by trying to break it before launch. The same exercise is repeated on three kinds of change: a different model, an edited prompt, or a changed feature. If the team later lets solvers submit their own clues, for instance, that feature change calls for another round. After each round, the team keeps a record of the results.